Through Amazon Bedrock, eleven models offer adaptive thinking in the Messages API: Claude Fable 5.1 and 5; Claude Mythos 5.1 and 5; Claude Opus 5.5, 5, 4.8 and 4.7; Claude Sonnet 5.5 and 5; and Claude Haiku 5.5. Adaptive thinking lets Claude judge whether a request needs reasoning and how much. Amazon Bedrock (bedrock-runtime) is listed as a separate platform with a different set of models.